The only backend engineer at a small logistics startup has nobody to look over his work before merging. His habit is to paste diffs into a chat one file at a time and ask what is wrong.

Claude Code's `/ultrareview` command fits this job better. Added in version 2.1.111 on April 16, 2026, it ran a comprehensive code review in the cloud, using parallel multi-agent analysis and critique. The release offered two forms. With no arguments, it reviewed the current branch:

```
/ultrareview
```

Given a pull request number, in the form `/ultrareview <PR#>`, it fetched that GitHub PR and reviewed it. To check a contractor's pull request number 482, the engineer would type:

```
/ultrareview 482
```